**Hi all, our engineering team needs different Claude Desktop 3P settings from everyone else. Is there a way to do that per team, and does it work with groups from our identity provider?**

Yes, with a permission policy in the Enterprise Admin Console. Save the **Connection** page first. Then go to **Organization settings > People > Permission policies**, click **Add permission policy**, and pick the group. Set only the settings that should differ from the organization-wide ones.

Groups synced from your identity provider work too. Each group can have one policy, so put all of engineering's differences into that single policy. A policy can change most settings, though some, such as the model list and managed MCP servers, have limits.